When your team has response files to place in a Google Cloud customer-owned storage bucket for Enterprise Frontier Safeguards (beta), they have a designated location. Those files are the only exception to a rule against adding, editing, relocating, or deleting objects in the folder that carries your Anthropic organization ID as its name. Inside that folder, put them under `review-responses/`.